The `lib/` and `examples/` directories of the anthropic-sdk-go repository are outside the reach of the code generator that produces most of the Anthropic SDK for Go. CONTRIBUTING.md states that the generator will never modify the contents of either directory. It says further that all files in `examples/` can be freely edited or added to.